An interior-design planner built on Claude is over budget, and the architect's first proposal splits the job among several cooperating models.

That lever comes last in an eval-driven cost-reduction search. Multi-model topologies, meaning arrangements in which models work as a team, are Step 6, and the usual verdict is never. In every comparison measured on representative benchmark evals, one strong model at the right effort beat every team shape on the cost-score plane. The earlier steps come first: check cache health, audit the prompt, walk model and effort combinations, tune the prompt on the frozen model, and confirm the result. A team is considered only after a task-shape preflight, a check that the task matches a documented exception such as a visible, checkable artifact. The benchmark result shows what to expect, so re-measure on the planner's own eval.